A reviewer who has finished looking at a Safety Case can have the team's answer saved to the bucket that received the case. A colleague who wants to park a backup in the same bucket, or edit an object already there, should not. A bucket that gets no Safety Cases takes no writes from your team at all. The permitted items are called response files, and the rule governs customer-owned buckets in Enterprise Frontier Safeguards (EFS, in beta) for Claude.